**Worked example: judging a long-running job with the claude-tag-oncall time chart**

This illustration, with made-up figures, applies the time chart rules in `references/charts.md` from Anthropic's claude-tag-oncall plugin. A responder reports that a job seems hung.

The verdict starts from the null hypothesis. Before any chart, Claude is to say whether anything is actually stuck, and as of when. Calling something "stuck" requires a stated threshold: no progress in the layer's own source for far longer than its typical step.

Every interval of the window then goes into exactly one of eight buckets. Suppose the result is working 50%, waiting on its own child tasks 0%, start-up 10%, deliberate waits (sleeps, backoff) 5%, waiting on infra 0%, blocked on a person 0%, stuck or retrying without progress 30%, and unaccounted 5%. Start-up, meaning submission until the first visible work, is always reported. Blocked on a person (an approval gate, requested input) is reported even at zero.

The largest bucket and every problem need a mechanism in the layer's own units: requests/s or ms per request for service time, bytes for a download or clone, attempts × timeout for a retry loop. Had a problem been attributed to infra, the verdict would call it subject-specific or fleet-wide, with at least one comparison sample.

Suppose the loop ran 30 attempts. The waterfall of steps in a zoom chart draws attempts as separate rows, forming a staircase, up to about 20. Thirty is past that limit, so the run becomes one row labelled "N attempts × T s".

The last chart is one bar summing to about 100%, with the unaccounted 5% drawn and each segment showing its percentage. The three 0% buckets are named in the caption, which lists every share. Parallel fan-out child jobs would occupy a separate bar underneath. The verdict must be entailed by this breakdown.